`chatTabEnabled` and `disableAutoUpdates` were among a fixed list of 11 feature-gate keys that the Claude apps gateway accepted in a policy's `desktop` block before Claude Code v2.1.232. That block, inside a managed policy in `gateway.yaml`, holds Claude Desktop settings. On those older gateway versions, every key outside the list was rejected at boot. Earlier still, before v2.1.227, the gateway also rejected `chatTabEnabled` and `chatAdvancedFileAnalysisEnabled` at boot.